A developer who wants to integrate with the Airwallex Platform while working in Claude can use a connector built for that job. The connector takes the form of an MCP server, MCP being short for Model Context Protocol, and it exposes tools such as `search_public_docs` and `get_balances`. In the Claude marketplace it appears under the name Airwallex Developer.